An admin who has finished setting up GitHub for Claude Tag can test the whole path by opening a draft pull request from a test channel, which serves as the end-to-end check. The link between the GitHub organization and the Claude organization can be confirmed separately: visit claude.ai/admin-settings/source-control, find the organization in the **GitHub** section, and check that its status reads **Connected**.